**Which object carries a project document's text in the Claude Compliance API**

A project document's text, its filename, its creation time, its identifier and its creator all appear together in one Claude Compliance API response object. The text is in `content`, the filename is in `filename`, and the creation timestamp is in `created_at`, a string in date-time format. The identifier is `id`, a tagged ID, and creator information is in `user`, which is an object or null. The object made up of these five fields is named `DocumentRetrieveResponse`.